REVIEW.md of the Anthropic Terraform provider requires that an error moved from apply to plan be raised only on a plan that would send the failing request. Terraform also validates the configuration of an imported resource whose block leaves the argument or nested block out. It validates under `plan -generate-config-out` and `plan -destroy` as well, and a value can be unknown at plan time. All of those situations must go on working as they do on the base branch. That can mean raising the error from `ModifyPlan`, where the planned action is known, rather than from a validator.